**Decision guide: who can act on a Claude API workspace problem**

Some tasks in the Workspaces part of the Claude API depend on a particular credential, permission or role. These questions match the situation to the caller it needs.

*Did archiving a Workspace return HTTP 409 with `storage_attached_during_archive`?* The archive went through, but External Storage was attached to the Workspace while the archive was under way, and it remains attached. Detaching it takes a second archive call, made by a caller with the `data-controls:external-storage:attach` permission:

```
POST /v1/organizations/workspaces/{workspace_id}/archive
```

*Is the task to retrieve, update or delete one service account member?* Those operations use `GET`, `POST` and `DELETE` respectively on this path:

```
/v1/organizations/workspaces/{workspace_id}/service_accounts/{service_account_id}
```

They require an OAuth access token with the `org:admin` scope. An Admin API key is not accepted.

*Where does that token come from?* It is obtained either by running `ant auth login --scope org:admin` or through a workload identity federation (WIF) rule. The same token requirement covers all five service account member endpoints, including the list and create operations.

*Did a request return HTTP 400 with `workspace_policy_violation`?* The request broke the organization's Workspace Policy, and the message identifies the rule. The person who can see and change that policy is an organization admin, working in the Console.